Pallet counts from two loading docks need adding in a brewery's Go logistics tool. The developer has started typing out a JSON description of the arguments and would rather not maintain it next to the struct that already says the same thing.

In the Go SDK's beta tool runner, `toolrunner.NewBetaToolFromJSONSchema` makes that second copy unnecessary. The SDK reflects over the handler's input struct and its `jsonschema:` tags to generate `input_schema`, the JSON schema that describes the tool's arguments. This struct:

```go
type CalculateSumInput struct {
	A int `json:"a" jsonschema:"required,description=First number"`
	B int `json:"b" jsonschema:"required,description=Second number"`
}
```

produces this schema:

```json
{
  "type": "object",
  "properties": {
    "a": { "type": "integer", "description": "First number" },
    "b": { "type": "integer", "description": "Second number" }
  },
  "required": ["a", "b"]
}
```

Each `int` field appears as `"integer"`, under the lowercase name from its `json` tag, and both land in `"required"` because of the `required` tag.